After seeing the same Property topic on five old finals in a row, Ben feels sure it will dominate his exam. He asks a classmate whether he can treat his study plan as a preview of the paper.

The plan itself says no. The forecast template of the exam-forecast skill, in the law-student plugin of Anthropic's claude-for-legal repository, ends with a part headed "[UNCERTAIN — framing]". It states how many past exams the forecast came from and continues: "Professors vary. Professors rotate. Topics that were emphasized in past years can be de-emphasized when the syllabus shifts. Treat this as a weighting heuristic for study time, not a prediction. The exam will include surprises."

Ben's five-for-five topic is a reason to give it more review time. It doesn't tell him what will be asked, since the professor may rotate away from it.